A freelance interior designer plans her projects in conversation with Claude, then has to switch to another program whenever a client agreement needs a signature. She wonders whether the signing step could happen in the same place as the planning.

The Claude Marketplace lists PandaDoc as a connector for this kind of work, under the tagline "Create, send, sign and track documents." According to the listing, PandaDoc lets users create documents, send them for signature and track them directly from a Claude conversation. For the designer, that covers the three steps she now handles elsewhere: producing the agreement, sending it to the client, and following its progress. The PandaDoc page in the Claude Marketplace carries an "Add to Claude" button, and she would connect her PandaDoc account to use the connector.